An auction platform's bidding assistant uses Claude's quicker option only in the closing minutes of a sale. The developer tagged those calls in a home-made counter, but the counter reset during a deploy and the week's split is gone.

That option is fast mode, and the usage endpoint of the legacy Usage and Cost API tracks it with the `speed` dimension. This request sets standard and fast usage side by side for each model:

```bash
curl "https://api.anthropic.com/v1/organizations/usage_report/messages?\
starting_at=2026-02-01T00:00:00Z&\
ending_at=2026-02-08T00:00:00Z&\
group_by[]=speed&\
group_by[]=model&\
bucket_width=1d" \
  -H "anthropic-version: 2026-10-21" \
  -H "x-api-key: $ANTHROPIC_ADMIN_KEY"
```

For fast mode alone, replace `group_by[]=speed` with the filter `speeds[]=fast` and keep `group_by[]=model`. The two valid `speeds[]` values are `standard` and `fast`. The endpoint supports Claude Console organizations and requires Admin API credentials; new integrations should go to the beta Usage and Cost Analytics API.